The author of an open-source help-desk starter kit wants to bump its default Amazon Bedrock model to the newest Opus, and she is writing the upgrade note that everyone who deploys the kit will read. She wants to know whether anyone should hold back.

One group should. Bedrock users who need zero data retention, meaning that prompts and responses aren't retained, should stay on Claude Opus 5.5 until their AWS or Anthropic account team confirms their account. Claude Opus 5.6 is a Covered Model that requires 30-day data retention unless the account qualifies otherwise. On an unconfirmed account, Claude Opus 5.6 either has its prompts and responses retained (retention on) or has its requests rejected (retention off).

Her note therefore lists two IDs: `global.anthropic.claude-opus-5-5` for those awaiting confirmation, and `global.anthropic.claude-opus-5-6` for those who are confirmed or who run with retention turned on.